# Worked example: four surprises in an upgrade to 0.3.346

A team runs a refactoring agent on the Claude Agent SDK for TypeScript. The agent uses the `acceptEdits` permission mode, a `sandbox` option, inline `settings` and a prompt stream. The team moves from 0.3.339 to 0.3.346 and works through four differences.

**1. File moves reach the permission callback.** The agent runs `mv`, and `canUseTool`, the app's permission callback, is called. Version 0.3.340 took `mv` out of what `acceptEdits` covers. The team wants moves to proceed, so it adds an allow rule:

```
Bash(mv *)
```

**2. A read exception stops working.** The `sandbox` option has a directory in `denyRead`, and the inline `settings` have an `allowRead` entry for a subfolder of it. From 0.3.345 on, an inline `allowRead` inside the option's `denyRead` doesn't apply. The team moves the entry into the option's `allowRead`.

**3. `filesystem.disabled: true` is ignored in one profile.** That profile sets the value in inline `settings`, while its `sandbox` option lists `credentials.files`. Version 0.3.346 stopped applying the inline value when the option lists any such files. The fix is to set it in the option.

**4. A query ends with a `TypeError`.** The app had been pushing control messages into its prompt stream. Since 0.3.346, prompt streams and `Query.streamInput()` refuse them with that error, which ends a `query()`. One kind is treated differently: `update_environment_variables` items are skipped with a process warning. The team removes all control messages from the stream.